Unstructured Transform, a plugin in the Claude marketplace that converts documents into structured data, takes its work as an asynchronous job. Results are delivered out of band through a download link that is short-lived. According to the plugin's listing, this arrangement means that even large documents never overwhelm the conversation.